Five dollars is "500" when budgeting a Claude Managed Agents (beta) session, and twenty-five dollars is "2500". The unit is the cent and the value is a string, so a developer who writes "25" gets a cap of 25 cents. In the Anthropic Rust SDK, the type that holds this string together with its currency is `BetaMonetaryAmount`. The budget must be supplied as the session is created.

```rust
let five_dollars = BetaMonetaryAmount::builder().amount("500").currency(BetaCurrency::Usd).build();
let twenty_five_dollars = BetaMonetaryAmount::builder().amount("2500").currency(BetaCurrency::Usd).build();
```